A junior front-end developer building shared browsing for a bike rental site wonders whether she can create the sign-in token directly in the web page and skip writing any backend code.

The Zoom plugin's get-started guide for the Zoom Cobrowse SDK, in Anthropic's knowledge-work-plugins repository, points the other way: "Generate JWTs server-side to protect your SDK Secret." A JWT (JSON Web Token) is signed with that secret, so the signing belongs on a token server. The guide's example uses the Node.js `jsonwebtoken` library and the HS256 algorithm:

```javascript
const jwt = require('jsonwebtoken');

jwt.sign(payload, SDK_SECRET, { algorithm: 'HS256' });
```

Here `payload` is the object holding the token's fields, such as `user_id` and `role_type`. Her web page then requests the finished token from her server, as the example does with `fetch('/api/cobrowse-token')`.